If later runs of a Claude scheduled task use a Microsoft 365 tool with no prompt, you may have chosen **Allow for all scheduled runs** at an earlier approval request. Undoing it takes two changes inside the task: switch it to **Manual**, and delete any approval that appears under **Always allowed**. The approval mode is set task by task, so **Manual** needs choosing on every scheduled task that uses the Microsoft 365 connector and whose changes you want to approve.